Kenji leads a team whose coding agent fixes bugs in repositories written in several programming languages. Before letting it consult a larger model, he wants evidence on quality and on price.

Anthropic reported such a test on April 9, 2026, for its advisor strategy, in which an executor model runs the task and asks an advisor model for guidance. On SWE-bench Multilingual, Sonnet 4.6 with Opus 4.6 as advisor scored 2.7 percentage points higher than Sonnet 4.6 alone, while cost per agentic task fell by 11.9%.

The two setups differed. The solo run used adaptive thinking; the advisor run had thinking turned off and used Anthropic's suggested system prompt for coding. Both used high effort with bash and file editing tools. Scores were averaged over five trials of 300 problems across nine languages.